Lena directs operations at a small event-planning company. Two chores landed on her desk today: a newly hired florist needs to be set up so that payments can reach them, and several outgoing payments are waiting for her yes or no.

Both chores are covered by the Melio plugin for Claude, which connects a company's Melio account to the chat. With it, users can set up how their vendors receive payments, so Lena can handle the florist's arrangement there. Users can also open pending approvals, meaning payments that still await a decision. Those approvals open in Melio, and Melio is where the user approves or declines them. Lena would use the plugin to open the waiting items and then make each decision herself in Melio.